**`HTTPS_PROXY` for the Claude Code server-managed settings fetch**

`HTTPS_PROXY` is the variable to set when Claude Code needs a proxy to fetch server-managed settings, the organization policy delivered from Anthropic's servers. There are three suitable places for it: an endpoint-managed `env` block delivered through MDM or `managed-settings.json`, which requires Claude Code v2.1.223 or later; the shell environment; or user settings. Define `HTTPS_PROXY` even when `ALL_PROXY` already points at the proxy.